Five minutes is the longest that a tunnel client in a Helm install of the Claude Enterprise MCP tunnel stack can allow in-progress calls to finish while it shuts down. An operator who leaves the setting alone gets 60 seconds. If calls to an MCP server need, say, 120 seconds to end, the value to raise is `gateway.drainSeconds` in `values.yaml`, which is capped at 300. On a running install, the edit must be applied before it's in use.